The Ory Agent Plugin for Claude Code includes six hooks, each running at a particular event. PermissionRequest runs when Claude asks for permission. PreToolUse runs before a tool call, PostToolUse runs after one, and PostToolUseFailure runs after a tool call fails. SessionStart runs when a session starts, and SessionEnd runs when a session ends.